# Annotated configuration: three fields of a scheduled deployment

The fragment below comes from a request that creates a scheduled deployment in Claude Managed Agents (beta), the feature that starts agent sessions on a recurring schedule. The agent, environment and initial event are omitted.

```json
{
  "schedule": {
    "type": "cron",
    "expression": "0 20 * * *",
    "timezone": "America/New_York"
  },
  "async_tools": { "type": "enabled" }
}
```

**`expression`.** Read the five POSIX cron fields left to right as `minute hour day-of-month month day-of-week`: minute 0 of hour 20, every day. The Claude Console generates and validates such expressions.

**`timezone`.** The value is an IANA identifier. Matching uses literal wall-clock time, so this job fires at 8:00 PM New York time whether EST or EDT applies. Clock changes affect other hours: a time missing from a spring-forward day (2 AM, for example) gets no trigger, and a time repeated on a fall-back day gets two. An 8 PM schedule is outside the 1–3 AM local window where this happens. Staying outside that window, or using UTC, is the approach for jobs that cannot tolerate a missed or duplicate execution.

**`async_tools`.** With `{"type": "enabled"}`, accepted on create or update, the deployment's sessions run with async tools, which can raise each run's runtime and token costs. Java and PHP call the field `asyncTools`; C# and Go call it `AsyncTools`. A 400 error comes back if one of the agent's models doesn't support async tools, checked both at enabling and when the agent changes while they are on. To turn them off, send `{"type": "disabled"}`. Sending `null` also returns a 400, although `null` is how a deployment's `budget` is removed. Changes reach the next run, since each session copies the value at its start.